**Q: We're consolidating two memory stores. My plan is to point each `anthropic_beta_memory` at the new store's ID and let Terraform update it in place. That should be a simple edit, shouldn't it?**

No. In the Anthropic Terraform provider, `memory_store_id` cannot be updated in place. Changing it replaces the resource: Terraform destroys the existing memory and re-creates it in the store you now name.

The argument is the ID of the memory store in which the memory (a text document at a path) is created, and such IDs take the form `memstore_...`. It is one of the three required arguments of `anthropic_beta_memory`, along with `content` and `path`. Treat any edit to it as a destroy followed by a create, not as a move.